The administrator at a textbook publisher clicks a button, sees an allow verdict come back from the company's new screening service, and reports that everything works. The developer looks at her logs and finds that the function written to review uploaded manuscripts never ran.

That outcome is expected. The service is an AI security server for Inference hooks, which only Claude Enterprise organizations can use, and the button is **Test connection**. **Test connection** does not send a file frame, the request with `type` `"file"` that asks for a verdict on an upload. A passing result therefore says nothing about the upload code.

Anthropic sends a file frame when a member uploads a file that a file check covers, and only to organizations with **Check files** on. File checks are in beta. To exercise that path, she can upload a covered file with the setting on, or feed sample file frames to her handler.